Game designers at a small studio configure character dialogue in a spreadsheet, and a tool turns each row into a Claude API call. Rows with blank cells or a zero in the length column keep coming back as 400 Bad Request, and the developer wants bad rows caught before they leave the machine.

The remedy for a 400 `invalid_request_error` is to validate the request structure before sending. Three checks apply:

1. `model` is a valid model ID.
2. `max_tokens` is a positive integer.
3. The `messages` array is non-empty.

A Python check on a request dictionary can cover them, where `valid_model_ids` is the studio's own list of valid IDs:

```python
def is_valid(body, valid_model_ids):
    return (
        body.get("model") in valid_model_ids
        and type(body.get("max_tokens")) is int
        and body["max_tokens"] > 0
        and bool(body.get("messages"))
    )
```

Failing rows go back to the designers, since a 400 is not retryable.